**Q: Self-hosted runner, `--trust-workspace false`. Settings committed in the repo stopped applying after an update. Where do they go now?**

Move them to user settings or managed settings. Claude Code 2.1.326 (November 16, 2026) changed self-hosted runners running under `--trust-workspace false` to ignore more repository settings than before, so a value that used to be picked up from the repository may no longer be.

The change was specific to self-hosted runners with that flag value. Go through the values your runner depends on, and set any that are being ignored at the user or managed level, where the release directed such values to go.